A grocery price-comparison agent on Claude Opus 5.6 queries two stores at once. Its code appends each store's answer as it arrives, with a short reminder after each, and the API returns 400.

The reminder is a turn-scoped system message (beta, `mid-conversation-system-clear-at-2026-08-21`). Like any system message with content, it cannot have a `user` message directly after it; an `assistant` turn has to come first. That holds while it renders and after it clears. Tool results are user messages, so the second store's result broke the rule.

Gathering the round's results into one user message, with reminders last, fixes the order:

```json
[
  { "role": "user", "content": [
    { "type": "tool_result", "tool_use_id": "toolu_01", "content": "Eggs: 3.49" },
    { "type": "tool_result", "tool_use_id": "toolu_02", "content": "Eggs: 3.19" }
  ] },
  { "role": "system", "clear_at": "next_user_message", "content": "Compare unit prices." }
]
```

Several reminders may follow that message consecutively.